**Q: A third-party marketplace I rely on now has its name refused by Claude Code. It isn't declared inline in my settings. Do I have to delete it?**

You can keep it. For a marketplace that isn't declared inline with `"source": "settings"`, wait until its maintainer renames it, then run:

```bash
claude plugin marketplace update <name>
```

While the name impersonates an official Anthropic marketplace, the marketplace and its plugins don't load. The publisher fixes this by renaming the marketplace in `marketplace.json`, and users then update the marketplace instead of removing it. Removal has a cost: `claude plugin marketplace remove <name>` also uninstalls the marketplace's plugins and deletes their data, options, and secrets where it can.